A question that turns on current legal authority or case law calls for a legal research platform such as Westlaw or Lexis, or for outside counsel, and Anthropic's legal plugin tells Claude to recommend exactly that. The reason is that its topic briefs only pull together material found in connected sources and are no replacement for formal legal research. Every such brief must also state the limits of what was searched. These rules come from the `/brief` skill in anthropics/knowledge-work-plugins.